Before a company reports quarterly earnings, an analyst may want positioning notes prepared and bull/bear scenarios (the optimistic and pessimistic cases) set up. Earnings Reviewer, a plugin in the Claude marketplace, covers this period ahead of the report with a skill that assembles estimate models, scenario frameworks and the key metrics to watch into a pre-earnings analysis. That skill is earnings-preview.